**`TranscriptsRemovalListsVersions` and `TranscriptsRemovalDeletesVersions`**

These two statements define removal for the transcripts role in the Amazon S3 Terraform file for Enterprise Frontier Safeguards (EFS). Both apply only when `aws:SourceIdentity` equals `anthropic-efs-transcripts-removal`. The first allows `s3:ListBucketVersions` with the prefix `transcripts/*`, and the second allows permanent deletion:

```hcl
{
  Sid       = "TranscriptsRemovalDeletesVersions"
  Effect    = "Allow"
  Action    = "s3:DeleteObjectVersion"
  Resource  = "${local.bucket_arn}/transcripts/*"
  Condition = { StringEquals = { "aws:SourceIdentity" = "anthropic-efs-transcripts-removal" } }
},
```

No statement in the transcripts role's policy grants `s3:GetObject`. This is the copy for review only; the customer runs the **Connect storage** dialog box's file.